An IT helpdesk bot can reset accounts, and its developer wants a technician to approve every reset before it runs. That rules out letting a helper execute everything automatically, so he has to process Claude's requests in his own code.

On Claude Platform, human-in-the-loop approval calls for the manual loop instead of the SDK tool runner (beta). Handling Claude's tool calls involves three jobs:

1. Parse the `tool_use` blocks, in which Claude calls a tool.
2. Format `tool_result` responses, which carry the tool's outcome back to Claude.
3. Handle errors with `is_error`.

In the helpdesk bot, the approval step sits between the first two jobs: the code reads the `tool_use` block, waits for the technician, runs the reset and returns a `tool_result`. If the reset fails, `is_error` is the field for reporting it. The manual loop also suits custom logging and conditional execution.